**Q: Our tunnel stack will run on a Kubernetes cluster. How does Anthropic come to know about the identity provider behind the tokens it presents?**

You register an OIDC issuer for it. Programmatic access for MCP tunnels on Claude Platform (research preview) relies on Workload Identity Federation, and it needs a registered issuer for the identity provider your stack presents tokens from. A Kubernetes cluster is one example; AWS IAM, Google Cloud, and GitHub Actions are others. If your organization has no such issuer yet, add it on the **Issuers** tab of the Workload identity page in the Claude Console, at `platform.claude.com/keys/workload-identity`. The issuer alone is not sufficient: you also need a federation rule with the `workspace:manage_tunnels` scope, and the rule's service account must be in the tunnel's workspace.